Whether a resource's service is on the list of HIPAA Eligible Services that AWS publishes is one of two facts reported per resource by a skill in the AWS Startups Solution Architecture plugin for Claude. The input is an AWS account's resource inventory, which can come from a local export or from a live pull through AWS Resource Explorer. That skill is called `hcls-stack-check`.